Bash tool requests in the Claude API draw tokens from three places. The tool's own definition adds a fixed number of input tokens. On top of that comes the tool use system prompt, which varies per model and applies any time a request contains a tool. The third portion changes from request to request: it comes from command outputs on stdout and stderr, from error messages, and from large file contents that the application returns to Claude after running a command.